**After adding a parent span in C#, update the tracer provider**

Wrapping Claude API calls in your own OpenTelemetry spans takes a change in the provider setup as well as at the call site. The tracer provider already subscribes to the Anthropic C# SDK through `com.anthropic.sdk.csharp*`, and it also has to subscribe to the `ActivitySource` that starts your spans. For a source created as `new ActivitySource("MyService")`, the builder carries two lines:

```csharp
.AddSource("com.anthropic.sdk.csharp*")
.AddSource("MyService")
```

The method for both subscriptions is `AddSource`.